`INVALID_PARAMETERS`, `NOT_SUPPORTED` and `INTERNAL_ERROR` are common error codes that the Zoom Apps SDK returns from `config()` and API calls. The Zoom plugin's troubleshooting guide explains each one. `INVALID_PARAMETERS` means a wrong argument format, so the developer checks the API docs for the correct parameter shape. `NOT_SUPPORTED` means the API is not available in the current context, which calls for checking the running context and `unsupportedApis`, a field on the result of `config()`. `INTERNAL_ERROR` means an internal SDK failure; the advice is to retry and check the Zoom client version.